The `match` block of the `anthropic_federation_rule` resource, part of the Anthropic Terraform provider (public beta), holds the conditions that a verified JWT must satisfy for the rule to apply. It has four attributes, each individually optional: `audience` (String), `claims` (Map of String), `condition` (String) and `subject_prefix` (String). The block cannot be left without a real condition, however. At least one of `subject_prefix`, `claims` or `condition` has to be set, a wildcard-only `subject_prefix` such as `*` does not count, and `audience` alone is not sufficient.